Nadia runs the scheduling server for a veterinary clinic. Before an appointment is booked, she needs the pet owner's name, email and preferred date, followed by a yes or no. She is about to start writing HTML for it.

The `build-mcp-app` skill in Anthropic's `mcp-server-dev` plugin says to pause first and check whether MCP elicitation covers the need, and to use elicitation if it does. The skill gives three reasons: elicitation is spec-native, it requires zero UI code, and it works in any compliant host.

Three needs fall to elicitation: confirming yes or no, picking from a short enum (a small fixed set of options), and filling a flat form such as name, email and date. For each one, the skill rates a widget, a custom interactive component rendered in chat, as overkill. Nadia's two requests are both on that list. Details are in `../build-mcp-server/references/elicitation.md`.